**Inputs to a coding assistant often carry their own backticks**

Users of a Claude-powered coding tool paste snippets wrapped in triple backticks, and those messages become eval cases. Wrapped in a three-backtick block for review, such a case can end the block at one of its own backtick lines, leaving the rest outside. The remedy is to find the longest backtick run in each case and exceed it: four around a run of three, six around a run of five. That per-case choice is the fence length in the markdown review file.